The monthly recap, which summarizes how a person has been using Claude, opens from Settings on the web and in Claude Desktop. Go to Settings > Wellbeing and select "View" under Reflect. In the older Settings layout, go to Settings > Reflect instead. The recap is offered on Free, Pro, Max, and Ultra plans, not Team or Enterprise, and needs memory turned on. Its rollout is gradual, so a user who does not see it yet can check back later.